Making accidental deletion hard without making greenfield teardown painful is the stated aim of the guard rails in Anthropic's example Terraform module for the Claude apps gateway on ECS Fargate (anthropics/claude-code, `examples/gateway/aws/terraform`). Out of the box, the RDS instance and the load balancer (ALB) are both protected against removal. When tearing the deployment down with `terraform destroy` is the real intent, the operator turns that protection off. The control is a single Terraform variable whose default is `true`, named `deletion_protection`.

```hcl
deletion_protection = true
```